**How to call Claude with a Linked billing customer's access token (Python SDK, `ant` CLI, HTTP)**

In Linked billing, a feature of the Claude Platform OAuth beta, each linked customer has an OAuth access token that bills only that customer. You send it where your operator service account's credential would otherwise go.

1. **Look up the token, and stop if there is none.** Handed a null token, the Anthropic SDK might fall back to your own credential, and the charge lands on you. Check before you construct the client.

2. **Unset `ANTHROPIC_API_KEY` in the environment.** The `ant` CLI prefers the key when it is present, and so does an SDK client that reads its token from `ANTHROPIC_AUTH_TOKEN`. Anthropic can then bill you for the request.

3. **Pass the token in the way your client expects.** With the Anthropic Python SDK, supply it as `auth_token`:

```python
import anthropic

if not customer_access_token:
    raise RuntimeError("No access token stored for this customer")

client = anthropic.Anthropic(auth_token=customer_access_token)

message = client.messages.create(
    model="claude-opus-5-6",
    max_tokens=1024,
    messages=[{"role": "user", "content": "Hello, Claude"}],
)

for block in message.content:
    if block.type == "text":
        print(block.text)
```

For the `ant` CLI, set `ANTHROPIC_AUTH_TOKEN` to the token for that command. In a raw HTTP request, put it in the `Authorization` header as a bearer token and omit `x-api-key`.

4. **Skip the extra billing markers.** The call above carries no `anthropic-user-profile-id` header and no `billing_policy`. On `/v1/messages` and `/v1/chat/completions`, the access token bills the customer by itself.

5. **Know where the request runs.** It executes in the workspace that you set as your app's default. Archiving that workspace revokes all tokens in it.